Confidential or private material hosted on a site needs to be limited to authorized users, and the step that achieves this also keeps it out of Claude answers built on web search. That step is password-protecting the files, which Anthropic lists as applicable to every content type. If Claude's search results already include the material, the owner should expect it to drop out eventually after the password is added, rather than right away.